**Worked example: the life of an RBAC group in the Anthropic Go SDK**

An administrator needs a group for a short project and manages it through the beta `client.Beta.Organization.RBACGroups` service in anthropic-sdk-go. RBAC stands for role-based access control. In the code, `client` is a configured SDK client, `groupID` and `userID` are strings, and error checks are omitted for brevity.

```go
groups := client.Beta.Organization.RBACGroups

group, err := groups.New(ctx, newBody)                    // anthropic.BetaOrganizationRBACGroupNewParams
group, err = groups.Update(ctx, groupID, updateBody)      // anthropic.BetaOrganizationRBACGroupUpdateParams
member, err := groups.Members.Add(ctx, groupID, addBody)  // anthropic.BetaOrganizationRBACGroupMemberAddParams
page, err := groups.Members.List(ctx, groupID, listQuery) // anthropic.BetaOrganizationRBACGroupMemberListParams
gone, err := groups.Members.Remove(ctx, userID, rmBody)   // anthropic.BetaOrganizationRBACGroupMemberRemoveParams
deleted, err := groups.Delete(ctx, groupID)
```

Creation goes to POST /v1/organizations/rbac_groups. The update is also a POST, sent to /v1/organizations/rbac_groups/{rbac_group_id}. Because `New` and `Update` both return `(*anthropic.BetaRBACGroup, error)`, the variable `group` can be reassigned.

Adding and listing members share one path, /v1/organizations/rbac_groups/{rbac_group_id}/members. `Add` uses POST and returns `*anthropic.BetaRBACGroupMember`, and `List` uses GET and returns `*pagination.PageCursor[anthropic.BetaRBACGroupMember]`.

When someone leaves the project, the argument changes. `Members.Remove` takes the user's ID as its positional string, where `Add` and `List` took the group's ID. It sends DELETE /v1/organizations/rbac_groups/{rbac_group_id}/members/{user_id} and returns `*anthropic.BetaDeletedRBACGroupMember`.

At the end of the project, `Delete` needs only the context and the group ID. It issues DELETE /v1/organizations/rbac_groups/{rbac_group_id} and returns `(*anthropic.BetaDeletedRBACGroup, error)`.